A data engineer at a broadcaster inherits a stalled project to transcribe old programmes kept in Amazon S3. The first design was built around live streams, and a later attempt with background jobs has started failing too.

Both troubles resemble common failure points listed in the Scribe Transcription Pipeline use case of the partner-built Zoom plugin for Claude (anthropics/knowledge-work-plugins). One is choosing RTMS for offline archive transcription: the plugin's `rtms` skill is for live media streams, while S3 archive transcription in the background is a job for Zoom AI Services Scribe. The other is expired S3 credentials for batch jobs. Batch mode, which uses `POST /aiservices/scribe/jobs`, is Scribe's variant for long recordings or many files. The engineer therefore has two checks: that the archive goes through Scribe and not RTMS, and that the S3 credentials for the jobs are still valid.